**Q: Is there a concrete before-and-after for the batch tool trick? I'm curious whether it changed what the model did.**

The Claude Cookbook recipe published March 5, 2025 recorded one, and the tool calls came out the same. The model was `claude-sonnet-5-5` on the Claude API, and the question was "What's the weather and time in San Francisco?" With only `get_weather` and `get_time` offered, Claude called both in parallel in one turn. With `batch_tool` added (a meta-tool that wraps several invocations of other tools), Claude again called both directly in one turn. Each run printed:

```
Tool: get_weather({'location': 'San Francisco, CA'})
Tool: get_time({'location': 'San Francisco, CA'})
```

That result covers one prompt on one model. On other prompts or models, Claude may make a single call and send the second only after the first result returns.